A logistics developer has built an agent that assembles a weekly delivery summary as a Markdown document, and she wants her function to hand the finished document back to Claude as one identifiable item. In the Claude Agent SDK, functions like hers are custom tools, and a custom tool's result can include a `resource` block. This block embeds a piece of content identified by a URI, and the content itself travels inline in the block's `text` or `blob` field. It suits tools that produce a generated file or fetch a record from an external system. Her TypeScript handler returns:

```typescript
return {
  content: [
    {
      type: "resource",
      resource: {
        uri: "file:///tmp/deliveries.md",
        mimeType: "text/markdown",
        text: "# Weekly deliveries\n..."
      }
    }
  ]
};
```

The SDK doesn't read from that URI. Binary content goes in `blob` instead of `text`, which works only in TypeScript.